Replacing what one browser operation returns, while every other operation passes through as is, takes a check on the member name. In a driver for the beta browser toolset (Anthropic's Python and TypeScript SDKs), capture the value from the parent's `execute`, compare `name` with `get_page_text`, and return your own version on a match. Code in that position is called an after hook. Here `redact` is your function. Turn off members the driver can't serve with `configs`, because overriding `execute` marks them all as implemented.

```typescript
// inside an overridden execute(ctx, name, input)
const result = await super.execute(ctx, name, input);
return name === "get_page_text" ? redact(result as string) : result;
```